**Worked example: a non-admin invites a teammate to Claude**

Priya is a regular member of a newly created Claude Team organization. She wants her colleague Tomás to join, and she has no admin role.

New Team organizations have member-to-member invites turned on by default, so Priya can do this herself. She opens the account selector in Claude, starts the invite flow, enters Tomás's email address and submits it. His address has to match one of the organization's allowed domains, the same restriction that applies to other ways of joining.

The next step depends on the organization's new member approval setting:

- **Approve one-by-one**, the default: Priya's request goes to an admin for review, and Tomás receives the invite only after the admin approves it.
- **Approve automatically**: the invite goes out at once, and Tomás can join immediately.

Priya's organization has kept the default, so Tomás waits until an admin approves. When he joins, he is given the default member role and placed in the lowest available seat tier.

**If the plan were Enterprise.** Member-to-member invites start disabled on Claude Enterprise plans. Unless an admin had enabled them in Admin settings, only admins could send invitations. Admins can also switch the feature off on a Team plan, with the same result.

**If nobody invited Tomás.** He could still get in through organization discovery, provided that the organization has enabled discoverability. During signup, a person with a matching email domain can find the organization and request to join. The organization configures whether such people are added automatically or must be approved.